# Comparing the Two Plugin Marketplace Validation Endpoints in the Claude API

The beta Plugin Marketplaces endpoints of the Claude API offer two ways to test a plugin marketplace, the place that Plugins live in. Both answer one question: would this marketplace synchronize into claude.ai? They differ in how the marketplace is supplied.

| | Validate Plugin Marketplace Repository | Validate Plugin Marketplace Archive |
|---|---|---|
| Method | POST | POST |
| Path | `/v1/organizations/plugin_marketplaces/validate_repository` | `/v1/organizations/plugin_marketplaces/validate_archive` |
| What is checked | A marketplace held in a public GitHub repository | A marketplace uploaded as a `.zip` of the marketplace directory |
| Connects the marketplace? | No | No |
| Stores the marketplace? | No | No |

Because neither call connects or stores what it examines, each is a check only.

The repository endpoint carries a condition on its input: the repository is a public one on GitHub. That condition is specific to the endpoint. The reference's type for a marketplace's source, `BetaPluginMarketplaceSource`, lists more possibilities than GitHub, with five values in total: `"directory"`, `"github"`, `"gitlab"`, `"manual"` and `"public_git"`.

Three object types related to validation are defined in the same Plugin Marketplaces reference. One is an error type, `BetaPluginMarketplaceValidationPluginErrorObject`. The other two concern warnings and differ by a single letter, the singular `BetaPluginMarketplaceValidationPluginWarning` and the plural `BetaPluginMarketplaceValidationPluginWarnings`.